A user's existing role and permissions in DualEntry decide what that user can do with ledger data from a Claude conversation. Under that rule, financial records across the ledger can be both accessed and created. This is how the Claude marketplace listing describes access for DualEntry, the plugin for searching, creating and managing DualEntry accounting data.